Knowing what a setting is called but not which section holds it is a common situation after a menu changes. In the new Organization settings layout that Claude Team and Enterprise plans are getting, you can look the setting up by name. Press Ctrl+K on Windows or Cmd+K otherwise, which works on most pages, to open the tool for this: Search, at the top of the page.